**Making tool handlers independent of escaping**

For a tool handler to give the same answer whichever Claude model version made the call, its logic has to work on decoded values rather than on JSON text. Escaping of Unicode and of forward slashes varies between versions, which is why raw string matching on serialized input is something Claude API applications should never do. A parser produces the decoded values: `JSON.parse()` for JavaScript code and `json.loads()` for Python code.

```javascript
// Never: serializedInput.includes('"route":"north/south"')

function isNorthSouth(serializedInput) {
  return JSON.parse(serializedInput).route === "north/south";
}
```